A mobile developer at a HIPAA-ready organization set up Claude Desktop months ago with an API key and still codes in the app with it. The administrator is puzzled, because he already locked Claude Code sign-in to the company's organization.

He locked it in only one place. `forceLoginOrgUUID`, the key that holds the organization ID, was set in Claude Code's managed settings alone. In that case a developer who already uses a Claude API key or a Claude Console account in Claude Desktop can keep running Code tab sessions with it.

Whenever developers use the Code tab of Claude Desktop, the administrator must also set `forceLoginOrgUUID` in the Claude Desktop policy. An Owner can copy the organization ID from claude.ai admin settings at claude.ai/admin-settings/organization.